`userPluginMarketplacesEnabled` is a boolean key of Claude Desktop on 3P, available since version 1.37937.0 and applied only while the app runs in third-party mode. It lets users add plugin marketplaces. When it is off, the app hides the marketplaces that the organization did not add and normally does not load their plugins. Off normally also stops plugins in skills folders, with their hooks and servers, and /plugin-authoring. Turning the key back on restores those marketplaces.